A shell script that has saved an ID such as `sesn_abc123` can fetch the details of that Claude Managed Agents session with one cURL call. The call needs a JSON content type, your API key, API version `2026-10-21` and the beta value `managed-agents-2026-04-01`. The endpoint is `GET https://api.anthropic.com/v1/sessions/$SESSION_ID`. To list sessions instead, keep the same four headers and drop the ID, which gives `GET https://api.anthropic.com/v1/sessions`.

```bash
SESSION_ID=sesn_abc123

curl https://api.anthropic.com/v1/sessions/$SESSION_ID \
  -H "Content-Type: application/json" \
  -H "x-api-key: $ANTHROPIC_API_KEY" \
  -H "anthropic-version: 2026-10-21" \
  -H "anthropic-beta: managed-agents-2026-04-01"
```